Notion runs its Custom Agents on Claude Managed Agents, according to Anthropic. Teams assign work to Claude straight from a task board. Claude picks up the docs, meeting notes, and connected data around each task, and the finished code, decks, and sites land back in the workspace for review. Dozens of tasks run in parallel. Notion's team has described an early prototype turning roughly twelve hours of work into twenty minutes.